**`user_profile_already_linked`: read how the description starts**

`user_profile_already_linked` reflects a limit in Claude Platform OAuth linked billing (beta) that applies on both sides. A customer's organization may have one connection to a given app at a time, and each of the app's user profiles may have one as well. A connection is the record tying the two together. The first words of `error_description`, either `This organization` or `This user profile`, show which side is taken. The error doesn't name the profile holding the connection.